A hotel chain agrees to host the storage for its conversations with a guest-messaging assistant, which runs Claude on Amazon Bedrock. The chain's cloud administrator asks the vendor two things: where to create it, and how to learn that something needs review.

Under Enterprise Frontier Safeguards (EFS), the vendor is the platform and the chain is the end customer. The S3 bucket and KMS key go in the Region where the vendor will create the chain's Bedrock project. A project planned for `us-east-1` means a bucket and key in `us-east-1`.

For alerts, the bucket needs S3 event notifications on `review-cases/` and `review-notices/`, so that no Safety Case goes unnoticed. The holder of the bucket and key reviews Safety Cases, which here is the chain. If the vendor held them, the same Region and notification settings would apply to the vendor.